Retrieving the actual file behind one version of an eligibility list takes a GET request whose path holds the version's ID followed by `/content`. Platforms can send it only if Anthropic has approved them for this. The Claude API calls this operation Download Eligibility List and groups it with the other Eligibility Lists endpoints in its beta User Profiles area.

```
GET /v1/user_profiles/eligibility_lists/{eligibility_list_id}/content
```